Changing a tool's definition in the middle of a conversation while keeping the prompt cache became possible on the Claude API through a beta dated September 22, 2026. Anthropic's changelog headline for it reads "Change a tool's definition mid-conversation and keep your cache". The mechanism is that a system message sent partway through the conversation, called a mid-conversation system message, may now hold the complete definition of a tool.